Functional but structurally incoherent code is a waste of time and tokens to iterate on and scale, and it eventually collapses so that the founder must rebuild. According to Anthropic, a startup gets such a codebase when Claude Code builds without guardrails and has to infer structural assumptions for itself in every session. The preventive step is to document patterns to follow, dependencies to avoid, and tradeoffs with their reasons, using Claude, before Claude Code produces any production code. This advice appears in the Founder's Playbook, Anthropic's guide to building an AI-native startup.